**Q: I usually run Claude Code's code review at max effort. Does that go to the background? And can I file a bug while Claude is still mid-reply?**

Both were addressed in Claude Code 2.1.232. In that release `/code-review` at high, xhigh and max effort began running in a background agent, as the other effort levels did. A max-effort review therefore runs in the background.

For reports, 2.1.232 made `/feedback` and `/bug` open immediately when you invoke them while Claude is responding. Earlier, both commands waited for the turn to finish before opening.